**Q: Compliance API permissions are all read-only, correct? I'd like to tick every one of them on a reporting key.**

Not all of them. Of the four Compliance API scopes an Enterprise Admin API key can hold, three read and one deletes:

| Scope | Covers |
|---|---|
| `read:compliance_activities` | The Activity Feed |
| `read:compliance_user_data` | User content and records, such as chats, files, and session transcripts |
| `read:compliance_org_data` | Organization-level data, such as metadata and effective settings |
| `delete:compliance_user_data` | Deleting chats, files, projects, project documents, and code artifacts |

A reporting key has no use for the delete scope, so leave it unselected. Whichever ones you choose, these scopes work only while the Compliance API is on. With it off, none of the four does anything.